**Runbook: three starting points for a Claude CMEK key in Google Cloud KMS**

Customer-managed encryption keys (CMEK) for Claude require a Cloud KMS key that carries an organization label and grants access to Anthropic's service account. What you run in the gcloud CLI depends on what already exists. Throughout, `<ORGANIZATION_UUID>` is your Anthropic organization ID in lowercase.

**No key ring yet.** Create one, then continue with the next case.

```bash
gcloud kms keyrings create <your-keyring-name> \
  --project=<your-project-id> \
  --location=<region>
```

**A key ring but no key.** Create the key with its label included. Omit the HSM flag only if you want software protection; Anthropic strongly recommends HSM.

```bash
gcloud kms keys create <your-key-name> \
  --project=<your-project-id> \
  --location=<region> \
  --keyring=<your-keyring-name> \
  --purpose=encryption \
  --protection-level=hsm \
  --labels=anthropic-org-<ORGANIZATION_UUID>=true
```

**An existing key.** Add the label first, because verification in Claude fails without it. The command keeps the labels that the key already has.

```bash
gcloud kms keys update <your-key-name> \
  --project=<your-project-id> \
  --location=<region> \
  --keyring=<your-keyring-name> \
  --update-labels=anthropic-org-<ORGANIZATION_UUID>=true
```

**All paths end with the grant.** Run the command below, then run it a second time with `--role=roles/cloudkms.viewer`.

```bash
gcloud kms keys add-iam-policy-binding <your-key-name> \
  --project=<your-project-id> \
  --location=<region> \
  --keyring=<your-keyring-name> \
  --member="serviceAccount:anthropic-cmek-client-us@gcp-anthropic-cmek-clients.iam.gserviceaccount.com" \
  --role=roles/cloudkms.cryptoKeyEncrypterDecrypter
```

Keep the `--member` address exactly as shown, and never swap in one delivered by email or chat. If your Google Cloud organization enforces domain restricted sharing, it blocks this grant until you add a project-level exception or allow Anthropic's Cloud Identity customer ID.